**Late changes in long conversations: what Claude's cache diagnostics can and cannot locate**

As a conversation on the Claude Messages API grows, an accidental edit can land far from the start of the prompt. Cache diagnostics, enabled by sending `diagnostics` with the prior response's `id` as `previous_message_id`, may report such an edit in two different ways.

In the first, the API finds the change and returns a `*_changed` type such as `messages_changed`. Usually that accompanies a fall in `usage.cache_read_input_tokens`. On rare occasions the count stays high, because a `cache_control` breakpoint placed earlier in the prompt still hit although content after it differed. The edit deserves a fix, but little is at stake. Compare this with the ordinary high-read turn, in which `diagnostics` is `null` and the cache simply hit.

In the second, the conversation is very long and its only change sits deep in the message list, beyond the comparison horizon. The response might then give `unavailable` in place of a precise location:

```json
"diagnostics": {
  "cache_miss_reason": { "type": "unavailable" }
}
```

That value says diagnostic information could not be provided. It is not an error. The feature is best-effort, and a request is never blocked or failed on its account.

Long conversations also tend to include pauses, which raise a separate limit. The fingerprint that the API uses to look up a `previous_message_id` is retained only for a short period. A turn sent long after its predecessor may find that record gone. To study a suspected late edit, send the two requests close together and compare those.